Staff at a regional agency keep asking their tenant administrator when Claude will be able to make posters and presentations. He wants to give them both today.

They are asking for Design and Slides in Claude Desktop for Claude for Government, which are in beta and off until an administrator turns them on. A tenant administrator or an organization owner can do it:

1. In the admin portal, go to **Settings > Config**.
2. Under **Product availability > Artifact types**, expand **Design** or **Slides**, turn on its switch, and click **Save changes**.
3. Repeat step 2 for the other setting.

Design and Slides are separate settings. If he stops after **Slides**, members see only the card and command for slide decks. Members need Claude Desktop 6.6395.0 or later, and they get the change when they restart Claude Desktop.